**Read, then write only if nothing changed**

Correcting a memory safely in a Claude Managed Agents memory store (beta, persistent across sessions) takes two Python SDK calls. The first reads the memory, which supplies its `content_sha256` hash. The second submits the corrected text together with that hash, so the edit is not applied if another writer got there first. In that case, repeat the read and try again on the newer state. The hash travels in the `precondition` argument of `memories.update()`:

```python
current = client.beta.memory_stores.memories.retrieve(mem.id, memory_store_id=store.id)
client.beta.memory_stores.memories.update(
    memory_id=mem.id,
    memory_store_id=store.id,
    content="CORRECTED: Always use 2-space indentation.",
    precondition={"type": "content_sha256", "content_sha256": current.content_sha256},
)
```